A photo that makes a business seem upscale supports only a guess, while a starting price printed on a pricing page is a fact. When Claude reports to an owner what it found on their website, it is told to keep these two kinds of statement apart, to flag anything inferred rather than read, and not to infer what the site doesn't actually say. The rule comes from the smb-onboard skill's website-research reference in Anthropic's Small Business plugin.